Priya runs a two-person startup that summarizes customer reviews with the Claude API. On Monday mornings she keeps a checklist of account chores, and one line has sat there unfinished for weeks: "figure out how to sign up for the right level of API access." She has searched for a form or an enrollment button and found none.

She can delete that line. On the Claude API, usage tiers are assigned automatically, and Priya does not have to apply, enroll or do anything else to be placed in one. She can see which tier she was given, along with her current rate limits, in the Claude Console. Asking for higher limits is a separate step: she can request them in the Claude Console once she is using at least 50% of her current limits.